**Maintenance window schedule: retiring the sample server API key on Kubernetes**

This cluster runs self-hosted Claude Managed Agents 0.16.0, and its server API key is still `<pick-a-strong-server-api-key>`. That sample value is publicly known, and in an upgrade from 0.17.0 or earlier the new release refuses to start with it. We replace it tonight on the running release, while no session is running.

| Time | Action |
| --- | --- |
| 21:55 | Turn off Argo CD's automated sync. Otherwise it can undo our changes and restart what we stop. |
| 22:00 | Stop clients and our own workers. |
| 22:00–22:06 | Wait 1 minute longer than `sandbox.idleTimeout` so that sandboxes save their memory store files. With defaults the wait is 6 minutes (31 on 0.15.0 or earlier). |
| 22:07 | Run `openssl rand -hex 32` and set the result as `CMA_SERVER__API_KEY` in the `cma-server-keys` Secret. |
| 22:09 | Save the server logs with the command below. |
| 22:10 | Scale the server's Deployment to zero, and scale it back up once its pods are gone. |
| 22:15 | Hand out the key, then start clients and workers. |

```bash
kubectl -n cma-server logs -l anthropic.com/role=server --prefix --tail=-1 > incident.log
```

The 22:07 edit touches one value only, because the encryption key lives in the same Secret. Where objects carry the earlier names, the Secret is `cma-onprem-server`.

Nobody may swap 22:09 and 22:10, since the restart erases the logs that show misuse. A `401` error after the restart points to a client that still sends the sample key.

Tomorrow we revoke any environment key that we don't recognize and check agents and vault credentials for changes. Automated sync stays off until everything runs again and Argo CD's source matches what we deployed.